# Choosing a masking pattern for Zoom Cobrowse form assistance

The partner-built Zoom plugin in Anthropic's knowledge-work-plugins GitHub repository includes a use case called Form Completion Assistant. In it, a support agent co-browses a customer's form, meaning the agent views the page live, through the Zoom Cobrowse SDK. Fields are hidden from the agent by the `piiMask` object in the SDK settings, which sets `maskType` to `"custom_input"` and lists CSS selectors in `maskCssSelectors`. The use case offers three privacy protection patterns: full, partial and contextual masking.

**Is the field an SSN, password, credit card or medical record?** Use full masking, the pattern the use case recommends. Matching fields are completely hidden:

```javascript
const settings = {
  piiMask: {
    maskType: "custom_input",
    maskCssSelectors: ".pii-mask, .sensitive, [data-private]"
  }
};
```

**Should part of the value stay readable?** Partial masking is suggested for phone numbers (showing the area code) and account numbers. The use case warns that revealing the last 4 digits is not natively supported by the SDK, so you write it yourself. Its sample function keeps the final four characters:

```javascript
function partialMask(value) {
  return '*'.repeat(value.length - 4) + value.slice(-4);
}
```

**Does the set of hidden fields depend on where the customer is in the form?** Contextual masking ties selectors to the step number. In the four-step sample loan application, steps 1 and 4 have no masking, step 2 masks `".ssn, .dob"`, and step 3 masks `".account, .routing"`. One limit applies: according to the use case, updating the SDK settings dynamically requires re-initialization in the current SDK version.